Mei looks after the order pipeline for a furniture retailer. Much of her code never answers a web request: it runs as scheduled tasks, pulls items off a queue, or executes when an AI agent asks for a tool. She is looking for protection that applies to code like this.

The Arcjet plugin in the Claude marketplace has a skill named `add-guard-protection` that was written for such code. According to the listing, it adds Arcjet Guard protection to AI agent tool calls, background jobs, queue workers and other non-HTTP code paths, meaning code that is not triggered by a web request. The listing marks it "Deprecated: use the `arcjet` skill instead." Mei uses `arcjet`, which replaces it and whose description also names AI agent tool calls, background jobs and queue workers, along with HTTP routes and MCP servers.